New hires at a hospital-scheduling startup keep asking Omar the same things: which variables to set, how tests are run, which mistakes everyone makes, and when to do each step. He wants the answers organized in the notes that Claude Code uses too.

Four of the sections that the claude-md-improver skill recommends for CLAUDE.md, Claude Code's project-context file, line up with those questions:

- **Environment** covers required variables and setup.
- **Testing** covers commands and patterns.
- **Gotchas** covers quirks and common mistakes.
- **Workflow** covers when to do what.

The skill, part of the CLAUDE.md Management plugin in Anthropic's claude-plugins-official repository, lists these alongside Commands, Architecture, Key Files and Code Style, and says to use only the relevant ones. Its audits flag related gaps as common issues, including missing environment setup, broken test commands and undocumented gotchas.